Scripts that resend every failed Admin API call need an exception when they create workspaces for Enterprise Frontier Safeguards (beta). One create response comes back after the workspace already exists, so a resend leaves you with a duplicate workspace next to the first one. That response is `workspace_created_incomplete`. Have the script stop when it sees this value and surface the response's message, which tells you how to continue.